One diagnosis gets one code. Offering alternatives, sibling codes or a category together with its children for the same condition counts as hedging and is ruled out. Where two ICD-10-CM codes seem to compete for a diagnosis, the tie itself shows an undetailed note, and the unspecified code is chosen. Claude receives these instructions from the icd10-cm-skill in Anthropic's Claude for Healthcare plugin, which identifies specificity as the place where most miscoding occurs.